**Our secrets manager needs an inventory before we deploy self-hosted Claude Managed Agents. What goes on the list?**

Three entries, each covering a different connection. The server API key authenticates requests to your server (`cma-server`); your applications, the `ant` CLI, and the admin CLI carry it. The inference credential is what the server presents to your inference provider on model calls, and the server is the component that holds it. The environment key belongs to workers, the programs that poll the server for work and run the agent's shell and file tools in your sandboxes. Each environment key covers one environment's work queue and sessions. In short, the first is for calling your server, the second is for your server calling the model, and the third is for workers picking up jobs.